For months, Hye-jin, a grant writer at a conservation charity, has drafted proposals in Claude Desktop, some in ordinary conversations and some as longer tasks. Her IT team says the app is moving to a single message box, and she worries that she will lose track of her older work.

Her earlier work remains where she can find it. The change is called unified Claude, and it combines chat and Claude Cowork so that she types without first choosing between them. With unified Claude turned on, earlier chats and Cowork tasks stay in the sidebar, so Hye-jin can look there for both kinds of past work. Unified Claude is on by default in current versions of Claude Desktop for organizations that use Amazon Bedrock, Google Cloud, or Microsoft Foundry.